# Troubleshooting: Claude Code stopped suggesting my next prompt

A prompt suggestion is the next prompt that Claude Code proposes in the input box after Claude responds. When suggestions are missing in interactive mode, work through these causes.

**The Prompt suggestions toggle is absent from `/config`.** The session has no feature flags. Claude Code hides the toggle and leaves suggestions off by default when a session doesn't fetch flags, as happens on a third-party provider or through a Claude apps gateway. The same applies to the first session after an install or upgrade while its flags have yet to arrive.

**Suggestions are missing only on some turns.** Claude Code skips individual suggestions in several situations. These include:

* a cold prompt cache, where skipping avoids unnecessary cost
* the point just after a conversation's first turn, in some sessions
* a previous response that ended in an error
* plan mode
* a teammate's session in an agent team, by default (the lead's session does show them)

**Suggestions vanished as usage climbed.** An account close to or at its usage limit gets none. Setting the environment variable to `true` holds this skip back until you actually reach the limit:

```bash
export CLAUDE_CODE_ENABLE_PROMPT_SUGGESTION=true
```

**A notice reads `Showing fewer prompt suggestions · use one to bring them back`.** You left many suggestions in a row unused, so Claude Code lowered how often it offers them. Accept one (`Tab` or `Right arrow` places it in the input, `Enter` submits it) and the usual frequency returns. Setting `CLAUDE_CODE_ENABLE_PROMPT_SUGGESTION` to `true` restores it as well.